**`advisory` on a Claude Approvals rule**

The `advisory` key of a rule in `.claude/approvals.yml` lists the names or calls of classifiers that Claude Approvals runs without making the rule depend on their answers.

```yaml
advisory: [claude/code_review, repo/change_risk]
```

You can be billed for the classifiers listed there. Each run of a `repo/` classifier is billed. For `claude/code_review`, you can be billed for a review at each push, even where Code Review is off or set to review less often.